The spend limit message in Claude Code, shown when usage credits on a plan with included usage reach a spend limit, names the limit that blocked the request. After `You've hit`, it can read `your monthly spend limit`, `your individual spend limit`, `your org's monthly spend limit`, `your team's shared budget`, or `your channel's monthly spend limit`. Organizations with usage-based billing see `usage limit` where others see `spend limit`, for example `You've hit your individual usage limit`.